**Positional prompts for Claude computer use**

A positional prompt identifies an interface element by where it sits and how it looks, as in "the blue Submit button in the bottom-right". It is a recommended fix when Claude, working through the computer use tool on the Claude API, clicks the wrong element entirely. The likely causes of that failure are an ambiguous instruction or visually similar elements near the intended one. A second fix is to break the interaction into smaller steps.